Missing fields and broken call analytics pipelines are what Zoom Phone developers commonly report after a deprecation migration to `call_history`. Swapping one endpoint for another is not enough, because the change is a schema migration. Legacy fields need a mapping layer to the call history and call element fields, old and new IDs should both be stored through the transition so records can be reconciled, and reports that depended on removed fields need updating. The Zoom plugin for Claude (anthropics/knowledge-work-plugins) covers this under "`call_logs` to `call_history` Migration Gaps".